"Is there anything to run?" is a quick check for a developer designing a Claude API integration. Take a help widget where a visitor types one question, reads the reply and leaves, with no email sent, no file written and no record updated. When an interaction like this has no side effects and no operation to execute, a tool would sit idle. One-shot Q&A of this sort is a poor match for tool use.